Error handling that watches only for 403 will miss some rejections of sandbox traffic. Three statuses are possible, 400, 403, and 404, when code in a cloud sandbox with `limited` networking makes a call that the Claude API restricts. The error message can then be matched to its call and fix. These status codes are what the Claude API restrictions in limited sandboxes, part of the Claude Managed Agents beta, return for the calls on their list.